**Only five matches from a large pile of interviews**

Priya, a user researcher, has stored many interview write-ups in a claude.ai Project. She asks her TypeScript Agent SDK agent what participants said about onboarding, and the lookup returns five matches although she knows more interviews covered the topic.

Five is the default cap. The `Projects` tool works on the claude.ai Project attached to the session, and its `project_search` method queries that project's knowledge base with the text in `query`. The optional `n` field caps the number of hits and defaults to `5`. A larger `n` lets the search return more:

```json
{ "method": "project_search", "query": "onboarding confusion", "n": 12 }
```

Once a relevant doc's location is known, the same tool's `project_read` method reads that doc by `path`.